A junior developer making her first edits to a fork of Anthropic's Long-Horizon Coding Agent Demo wants her names to match the existing code, and she is unsure what each branch holds. The original repository, anthropics/riv2025-long-horizon-coding-agent-demo, is archived and no longer reviews pull requests.

Its ONBOARDING.md sets these conventions. In Python, functions and variables use snake_case and classes use PascalCase, as in `get_secret()` and `GitManager`. In TypeScript and React, components use PascalCase and functions use camelCase. The guide found no linting config in the repository, so she follows these rules by hand.

The guide names three Git branches:

- `agent-runtime`: the generated app, meaning the code that the agent writes
- `issue-N`: alternative per-issue branches
- `kb/improved-harness`: the active branch for the harness, the system that runs the agent

To read the agent's output, she opens `agent-runtime`.